Support at a language-agnostic code-hosting startup already runs on Zendesk, and a homemade loop asks it for new tickets over and over before handing them to Claude. The developer who inherited the loop would rather have the help desk make the first move.

A support ticket system such as Zendesk can be the trigger for a Claude routing service. In the push-based approach, the ticket system starts your code by sending a webhook event to your routing service, rather than your code pulling tickets on a schedule. On receiving the event, the service classifies the intent and routes the ticket.

To switch, the developer keeps the classification script wrapped in a service and exposes a public endpoint, which push-based routing requires. In return the design is more web-scalable than the loop, a pull-based setup that might make unnecessary calls to the ticket system when it runs too often.